The `aia-generation` skill in Anthropic's claude-for-legal repository reads `AI role` from the company profile. When the value is `Both`, meaning the company is a provider/builder and also a deployer, Section 6 of the AI impact assessment must include one mapping table per regime with this header:

```markdown
| Obligation | As provider | As deployer |
|---|---|---|
```

The skill's reason is that most regimes impose materially different obligations on providers and deployers, so a single undifferentiated list misses obligations and conflates risks.